The **Client secret** of a Google OAuth client is stored with the managed MCP server entry in Claude's Enterprise Admin Console when Claude Desktop on third-party inference connects to Google's remote MCP servers. Those servers don't support dynamic client registration, so an admin supplies an OAuth client from the organization's Google Cloud project. Google's token endpoint demands the secret even when that client is of the **Desktop app** type. The console can hold the value because Google does not regard a Desktop-app client secret as confidential.